**Q: We need `max` effort on Claude Sonnet 5.5 for hard coding work, but the self-initiated review passes are expensive. Can we keep the depth and lose the reviewers?**

Largely, yes. This system prompt text points the thoroughness of `xhigh` and `max` at the task itself:

```text
When the work the user asked for is done and its checks pass, stop and report. Don't start extra rounds of review or hardening on your own, and don't launch reviewer subagents unless the user asked for a review. If you think a deeper review is worth doing, say so at the end.
```

In tests on coding tasks at `max`, Claude Sonnet 5.5 stopped launching reviewer subagents, and session cost fell by about a third with quality unchanged. The main agent's self-started reviews become less frequent but don't vanish.